Svetlana runs the help desk at an insurance broker and only learns that someone has used up their allowance in Claude Desktop on 3P when they phone to complain that Claude stopped. She would rather hear about it automatically.

When the per-user token cap set by `inferenceMaxTokensPerWindow` (since version 1.2581.0, effective only with `inferenceTokenWindowHours` also set) stops Claude on a device, that device sends an event named `custom3p_token_limit_reached` to the organization's collector. The collector can then alert an admin. Two conditions apply: `otlpEndpoint` must be set, and `otlpDesktopLogLevel` must be anything other than `off`. If either is missing, no event arrives. With both in place, Svetlana can build an alert on `custom3p_token_limit_reached` in the collector and see each stop as it is reported.